A team that already handles Claude API model IDs, both dated ones like `claude-haiku-4-5-20251001` and dateless ones like `claude-opus-4-7`, may want to know where on Google Cloud both formats carry over unchanged. Dated IDs belong to models older than the Claude 4.6 generation, and dateless IDs belong to that generation and later. The offering that follows the Claude API in both cases is Claude Models on Google Cloud (Anthropic managed).